Quality bars decide whether a Claude API latency change that can alter the model's answers is acceptable, using the project's eval. By default the bar is today's result: the change must score no worse, allowing for normal run-to-run noise. When the application's owner permits lower quality in exchange for speed, the bar drops to a floor, which is a number the owner gave or, if none was given, the eval's passing score.